**Seeing what an agent did on one evaluation task**

Someone testing a tool often wants to compare the expected answer with what an agent returned, and also to learn how long the task took, how the tool was called and what the agent thought of it. The evaluation report from the "Tool evaluation" Python notebook in the Claude Cookbook (September 10, 2025) places all of this in one entry per task. The fields are named Prompt, Ground Truth Response, Actual Response, Correct (shown as ✅ or ❌), Duration (for example 20.41s), Tool Calls, Summary and Feedback.